**A new organization exists, but staff cannot use Claude yet**

Fatima has just become the owner of a newly created organization for her agency's training unit. Setup is incomplete, and two instructors have already written to say that they cannot use Claude. She has begun a handwritten list of guesses about what might be missing.

Two pages in the Claude for Government organization admin portal replace that list. The **Setup wizard** is where an owner finishes setting up a new organization, so it fits the unfinished configuration. The **Readiness** page shows what is blocking users from using Claude, and it also shows where each item is resolved.

Fatima can work through the Setup wizard to complete the organization, and open Readiness to see what stands between the instructors and Claude and where to go for each blocker.